**Q: `TryPickCompaction` returned true but `compaction.Content` is null. Is the Anthropic C# SDK dropping data?**

The SDK isn't losing anything. With Claude's compaction beta (`compact-2026-01-12`), a null `Content` on a `BetaCompactionBlock` is how a failed compaction looks. `TryPickCompaction` only tells you what kind of block you have, and the null check tells you the outcome:

```csharp
if (block.TryPickCompaction(out BetaCompactionBlock? compaction))
{
    Console.WriteLine($"compacted: {compaction.Content is not null}");
}
```

That line prints false for a failure and true otherwise. Resist printing the value itself to investigate. When `Content` is present it may include secrets, so an application should output only the result of `compaction.Content is not null` and neither show nor log the content.